A volunteer maintainer is reviewing a pull request that explains how to handle sign-in tokens and when an app is allowed to perform a certain action. The author mentions that an AI assistant wrote most of it. She wonders whether correct-looking code is enough to merge. According to the Zoom plugin's contributing guide in the anthropics/knowledge-work-plugins repository, two of the areas she is looking at need a human. Business logic requires review because it involves "Zoom-specific requirements and policies". Security practices require review because they "Must be verified against official guidance". In practice she compares the rules about app behavior with Zoom's own requirements and policies, and she checks the token handling against official guidance, rather than trusting that either part is right because the code runs.